**When should a subagent watcher stop reading?**

A script that echoes a subagent's words in Claude Managed Agents (beta) needs both something to print and a reason to exit. With the Python SDK, it reads the subagent's session thread stream and branches on `event.type`:

```python
with client.beta.sessions.threads.events.stream(
    thread.id,
    session_id=session.id,
) as stream:
    for event in stream:
        match event.type:
            case "agent.message":
                for block in event.content:
                    if block.type == "text":
                        print(block.text, end="")
            case "session.thread_status_idle":
                break
```

Only text blocks get printed, taken from each `agent.message`. The exit comes once the agent is waiting for input, signaled by `session.thread_status_idle`.